So that users do not have to start over each time, Anthropic gives Claude several ways to retain what it has been told. Preferences meant for every conversation go into Instructions for Claude. Files, instructions and context tied to one piece of work are grouped in Projects. Context from earlier conversations is held by Memory. A saved skill, the Claude product overview adds, gets repeated the way the user likes it done.